**Q: I copied my Slack bot token, but the Claude Cookbook data bot is prompting for a second one. Which is which?**

The Python Slack data analyst bot for Claude Managed Agents needs two Slack tokens:

- `SLACK_BOT_TOKEN` is the Bot User OAuth Token (`xoxb-...`), copied from OAuth & Permissions.
- `SLACK_APP_TOKEN` is an App-Level Token (`xapp-...`), generated under Basic Information → App-Level Tokens with the scope `connections:write`.

The setup code loads both from `.env`. If one is missing, it prompts for it and saves it there, so restarts don't ask again:

```python
load_dotenv(override=True)
for key in ("SLACK_BOT_TOKEN", "SLACK_APP_TOKEN"):
    if not os.environ.get(key):
        os.environ[key] = getpass(f"{key}: ")
        set_key(".env", key, os.environ[key])
```

Adding them to `.env` beforehand skips the prompt. The file is already in `.gitignore`, and you must never commit it to version control.